A software company has its tunnel into the private network running, with an internal documentation search tool behind it. The developer building the support assistant is stuck on one point: the server's internal address means nothing outside the network, so what address should Claude be given?

With MCP tunnels on Claude Platform, a research preview on the Claude API, every exposed Model Context Protocol (MCP) server receives a hostname under the tunnel domain. For a documentation server it could look like this:

```
docs.<your-tunnel-domain>
```

That hostname is what the developer hands over, and there are two places to do it. For an agent, he attaches the hostname in the Claude Console. For direct Messages API requests, he passes it through the MCP connector. A second exposed server gets its own hostname, which the tunnel's proxy uses to route requests correctly.